**Q: After I reword an agent's system prompt, must I update the deployment that uses it in a separate step?**

One run handles both. To change a Claude Managed Agents resource that the Anthropic CLI's `ant apply` manages (`ant` 2.18.0 or later), edit its file and run `ant apply` again. In an agent file, the YAML frontmatter is the config and the Markdown body is the system prompt, so you edit the body.

The agent gets a new version, and whatever references it, such as a deployment containing `agent: ../agents/summarizer.md`, is updated in the same run.

```sh
ant apply --dry-run -v agents/summarizer.md   # print the plan, change nothing
ant apply agents/summarizer.md                # print the plan, then ask
```

Read the plan before approving, because it also covers everything else tracked in `claude-lock.json`.